**I assumed that rerunning the same cases adds no information and only new cases tighten an eval. Is that so?**

No, repetitions count too. For a pass-rate metric on an eval of a Claude-powered app, the noise floor (the size of score swing that can't be told apart from chance) scales roughly like this:

```
noise floor ~ 1/sqrt(n·reps)
```

Here `n` is the number of cases and `reps` is how many times each case is run. Both sit under the square root, so raising either one shrinks the noise. As a reference point, 25 cases run twice each gives about ±14 points. The formula is an approximation, and it applies to pass rates.